**Q: Test permissions for the local Microsoft 365 connector showed an unapproved permission, so I followed its link to Microsoft's approval page. Do I have to run the test again by hand?**

No. If you open Microsoft's approval page from the link in the test's result and then return to the Claude Desktop configuration window, the window checks the permissions again by itself.

**Test permissions** is an option in the in-app configuration window of Claude Desktop on 3P, in version 20.3155.0 or later. After you sign in to Microsoft, it lists each permission that the local Microsoft 365 connector doesn't have approved yet, along with the tools that can't work without that permission.